Families who want to see their children's progress in tutoring can watch highlight reels that Claude generates from the sessions. For the tutors, Claude supports preparation through analysis of previous sessions and creation of custom lesson plans. Anthropic's case study of ClassDojo describes both functions as part of the ClassDojo product called Dojo Tutor.